Claude Sonnet 4.6 supports adaptive thinking, and that is the recommended thinking mode for it. The model is a previous-generation Sonnet; the current one is Claude Sonnet 5.6. Live support for adaptive thinking can be checked through the Models API, as in this Python SDK filter across all models:

```python
[m for m in client.models.list()
 if m.capabilities and m.capabilities.thinking.types.adaptive.supported]
```